**I just cloned anthropics/oncall-kit. Am I supposed to fill in STACK.md by hand?**

No, it is a generated file. In Anthropic's On-Call Kit, `oncall-setup` produces `STACK.md` during Phase 0, called Discover, working from the template at `templates/STACK.md`. The finished file maps each capability that the kit's skills rely on, such as `metrics` or `pager`, to the tool connection that provides it. Because it describes the connections in place when it was generated, the template's header comment tells you what to do later: "Regenerate when connections change." If your team adds, removes or replaces a connected tool, generate the file again.